Expiry is normal for a token exported to administer a Claude Console organization with the `org:admin` scope: it has a short life, and the environment variable holding it is never refreshed automatically. The sign to watch for is a 401 response. Recover in two stages with the `ant` CLI. First repeat the export alone, which fetches a new token when the previous one has expired. If that doesn't end the 401s, repeat your original `ant auth login` command, followed by the export into `ANTHROPIC_AUTH_TOKEN`:

```bash
export ANTHROPIC_AUTH_TOKEN=$(ant auth print-credentials \
  --profile admin --access-token)
```